Irreversibility is the main risk to plan for: once zero data retention (ZDR) applies, your company has no way to undo it, and the Anthropic account team might not have one either. The reach can be broad, extending to all projects linked to the company, even those linked later by you or by Anthropic after the terms are accepted, and possibly to models outside those terms. The Google Cloud data retention setting on a project might not block it. This describes Claude Models on Google Cloud (Google managed).